A design engineer has worked with the same supplier for years. He asks whether the assistant could simply confirm that the supplier is allowed to see a controlled drawing, so that a quote request can move on.

The `supplier-quote-request` skill in the Claude for Manufacturing plugin tells Claude not to do that. Its instruction is "Do not assess eligibility." Whether a given supplier may receive controlled technical data is a compliance determination, and it has a named owner at the plant. The skill defines its own job as three steps: notice, stop, and route the matter to that owner. To support the handoff, Claude is to name what was found and where, and state the question to be answered, usually whether the supplier holds the required registration and whether an export authorization covers the disclosure.